# Decision guide: which parts of Sign in with Claude fit your product?

Sign in with Claude is an Anthropic feature, in beta since December 16, 2026, that lets people use their Claude account to sign up or log in. These questions help a developer decide what to support.

**Do you have your own app or website with a login page?**
Claude can be a sign-in option there. Anthropic offers this in addition to sign-in for plugins, the integrations that connect Claude to apps and tools.

**Do your customers use Claude Platform?**
If so, you can also let eligible organizations link their billing. If they don't use Claude Platform, the condition for that option isn't met.

**Do you want whole organizations connected to your plugin?**
Look at auto-connect, through which Team and Enterprise admins connect plugins for everyone in their organization. You don't have to choose between the two, because Sign in with Claude works alongside it. Anthropic's position is that supporting both widens a plugin's reach by easing the connection for individuals as well as organizations.

**Are you expecting users to bring their Claude credits or plan usage?**
Signing in with Claude doesn't provide that. It covers account creation and login only, and it includes neither Claude credits nor usage from a Claude plan.

**Ready to add support?**
The starting point is Claude Console: create an app there, then work through the steps in Anthropic's docs.